Project tags, which label Claude projects with cost codes for spend reporting, are available in beta on Claude Enterprise plans. Eligible organizations have them on automatically, with no setting to turn on. Several configurations are excluded: a HIPAA configuration, customer-managed encryption keys (CMEK), zero data retention (ZDR, including ZDR for Claude Code), minimal data retention, and data stored outside the US. Organizations that route Claude Desktop through their own model provider can't use project tags either.